**Layered custom roles**

Layering is the approach that additive custom roles enable on Claude Enterprise plans: a base role covers common features, and additional roles add specific capabilities and admin permissions. For example, an "All Users" group has a "Standard Access" role with web search and memory, and an "Engineering" group has a "Developer" role with Cowork and Claude Code. A member in both groups gets all four capabilities.